**What are the "permission settings" in Claude Code's settings files for?**

*I just opened the settings reference for Claude Code and there's a whole group called permission settings. What do those keys control?*

They govern three things. First, they decide which actions Claude can take without stopping to ask you. Second, they set the default permission mode that a new Claude Code session starts in. Third, they shape what the auto mode classifier allows, the classifier being the component that reviews actions when a session runs in auto mode.

Keys in this group include `allowManagedPermissionRulesOnly`, which an organization deploys in managed settings to limit developers' rules, and `autoMode`, which adds your own rules to the classifier.